**Design note: version assumptions in our client wrapper for the Anthropic Python SDK**

Our wrapper has four modules. This note records which SDK release each module relies on, so that nobody lowers the dependency below what the code needs.

**Transport.** The module uses `DefaultHttpxClient` and its asynchronous counterpart `DefaultAsyncHttpxClient`, both introduced in version 0.24.0 (2024-04-09). That release also gave models the `to_dict` and `to_json` helpers, which we use when storing responses. Our capacity notes quote the connection defaults set in version 0.22.0 (2024-04-04), when HTTP `max_connections` rose to 1000 and `max_keepalive_connections` to 100.

**Retry metrics.** We read `retries_taken` from the raw response class, where it appeared in version 0.33.0 (2024-08-09). The retry count header is a separate mechanism. The SDK began sending it in version 0.35.0 (2024-10-04), and the same release made it possible to override it.

**Batch jobs.** Submission depends on the Message Batches API, added in version 0.36.0 (2024-10-08). The cleanup step removes finished batches through the message batch delete endpoint, which came later, in version 0.43.0 (2025-01-14).

**Bedrock path.** A separate module sends messages through the Bedrock client. That client gained the Messages API in version 0.18.0 (2024-03-04), `copy` and `with_options` in version 0.25.0 (2024-04-09), and the `profile` argument in version 0.35.0 (2024-10-04). We use all three.

**Decision.** The wrapper requires version 0.43.0 or later, because batch deletion is the newest feature it calls. Without the cleanup step, the requirement would be 0.36.0.